**One slot never comes back**

Most cases in a streaming Claude API eval have finished, but one worker remains occupied by a connection that sends keepalives and nothing else. Those keepalives can continue forever and defeat any timer that watches for inactivity. Reclaiming the slot takes a limit on how long the case may run in total, whatever the stream is doing: a hard per-case wall-clock ceiling. The stopped attempt gets no zero in the scores. It is recorded as a timeout in `errors.jsonl`, the file for attempts without scorable output.